Release `0.0.2-beta` of the Zoom Video SDK Unity wrapper is "substantially behind" the native 2.5.0 package family, in the words of the Unity versioning and compatibility reference in the partner-built Zoom plugin (anthropics/knowledge-work-plugins repository). The reference lists this gap under the heading "Contradictions or drift to watch", as a mismatch between the wrapper and the native Zoom Video SDK packages that developers should keep in view.